**Q: New to this. What does the "design step" in rfq-to-quote actually make?**

Step 7 of the `rfq-to-quote` skill, part of Anthropic's Claude for Manufacturing plugin, tells Claude to build an internal estimating model for each line of the inquiry in a new Autodesk Fusion document. Every feature in the model has to cite its source, and a document-integrity check runs both before and after. The step's output is a record called the geometry estimate, emitted with `approval.status: draft` and shaped according to `../../shared/contracts/geometry-estimate.md`. Before making the first CAD call, Claude is told to read `reference/design-step.md`. The estimator confirms the model afterwards, at Gate 3 in step 8.